**Q: My script tests a telemetry destination through the Claude API and got a 200 back. That means the destination accepted the test span, doesn't it?**

Not necessarily. The Test a Telemetry Destination endpoint is this call:

```
POST /v1/organizations/telemetry_destinations/{destination_id}/test
```

It returns status 200 whether or not the destination answered with a 2xx status, so the HTTP status of the response does not tell you the outcome. Read the response's `result` instead. It has either the type `success` or the type `failure`, and a failure carries the reason in `error`. Your script should check the type of `result` and look at `error` when the type is `failure`.